Years of raw sensor recordings from a wind farm sit on a storage array on site. An engineer wants an agent to hunt through them for vibration patterns where they are, without copying the recordings elsewhere.

Claude Managed Agents (beta) offers a self-hosted sandbox for agents that work on data that can't leave your network. You run a program called a worker on your own infrastructure, it carries out the agent's bash and file tool calls, and the agent's files and processes stay on it. The engineer's analysis scripts therefore read the recordings in place.

There is a limit to this. Whatever a tool returns to the model still reaches the Managed Agents service. A script that prints a short statistical summary sends that summary, and a command that prints rows from a recording sends those rows.